**Briefing: investigations through the Didit plugin for Claude**

*What it covers.* Didit is an identity and fraud plugin in the Claude marketplace, delivered as an MCP (Model Context Protocol) server. According to its listing, the server lets users run investigations across cases, blocklists and review queues. The listing also says users can track billing, credit balance and live conversion rates.

*Case tools.* Six of the listed tools begin with `didit_case_`:

- `didit_case_create`
- `didit_case_get`
- `didit_case_list`
- `didit_case_manage`
- `didit_case_search`
- `didit_case_statistics`

*Blocklist, allowlist and list tools.* Another six tools deal with lists. The blocklist has three of them: `didit_blocklist_add`, `didit_blocklist_get` and `didit_blocklist_remove`. One allowlist tool is named, `didit_allowlist_add`. The remaining pair, `didit_lists_create` and `didit_lists_delete`, carry the general `didit_lists_` prefix.

*Whose authority applies.* Several of these names refer to changes rather than lookups, such as creating a case, removing a blocklist entry or deleting a list. The listing's statement on access therefore bears directly on investigation work: every action runs as the authenticated user and respects that user's existing Didit roles and permissions. By that account, when an investigator asks Claude to add an entry to a blocklist, the action is carried out under the investigator's own Didit identity and within the permissions that the investigator already holds in Didit.